**Code sessions and earlier conversations in Chat (Claude Desktop on 3P)**

Code sessions are unreadable to Claude in a Chat conversation in Claude Desktop on third-party (3P). The user's earlier chats and tasks are treated differently: Claude can search and read them in Claude Desktop 19.56994.0 or later. On versions before 19.56994.0, Claude in Chat can't read other chats and tasks either.